**Session briefing: "Code for loved ones" at Code w/ Claude 2026 Tokyo**

One of the Builder stage talks on the agenda of Code w/ Claude 2026 Tokyo came from Siyuan Yan (Matt) of Kyushu University. Its full title was "Code for loved ones: Building customized software to bypass language barriers with my girlfriend," and it was scheduled in the morning block from 10:45 to 11:15 Japan Standard Time (JST).

The talk told the story of a solo builder who used Claude to make an app for two people, himself and his girlfriend. The app had two purposes. It let the couple get around the language barrier between them, and it helped each of them learn the other's language.

Language was also a practical matter for the conference itself. Most sessions at Code w/ Claude 2026 Tokyo were given in English, and a smaller number were given in Japanese, with those marked as such on the agenda. Yan's session carried no Japanese marking. Live simultaneous interpretation ran in both directions for the whole event, so an attendee more comfortable in Japanese could follow an English talk and an English speaker could follow a Japanese one. Office hours were held in English.

In the same 10:45 to 11:15 slot, the Founder stage hosted Wonjin Hur of Myrealtrip with "From Claude prototype to production: How Myrealtrip builds and ships AI workflows."